Skipping Anthropic's review is possible for a Sign in with Claude OAuth app (beta) if you accept a narrow audience: the members of your Claude Console organization and nobody else. A company dashboard used only by those members fits this case. Once the restriction is saved, the Console shows the app as **Active**. Plan ahead, because widening access afterward may block members until Anthropic gives approval. You make the choice in the Claude Console on the **Settings** tab, by picking your organization under **Who can link**.